**MCP Inspector CLI exits 1. Is my server broken?**

*New to this. I got exit code 1 and have no idea whether to look at my server or at what I typed.*

Exit `1` covers two situations, and the `code` in the JSON error line on stderr separates them.

With `usage`, the MCP Inspector CLI refused your command line. Causes include a malformed or wrongly typed `--tool-arg`, invalid JSON, a missing, unknown or conflicting flag, and an unsupported URL scheme. Fix the command.

With `error`, something unexpected broke.

You may also see exit `1` with a more precise name, because a refusal that has a more specific code keeps it. Examples are `store_unavailable` for an unreadable secret store and `events_unsupported` for Events methods on a legacy connection or a server that doesn't advertise them.